Hiring more compliance staff stops being a workable answer as regulations keep evolving, according to Anthropic. Fines are only the direct expense of falling behind; the further cost is that repetitive checks consume most of a compliance team's time, which then isn't spent catching sophisticated threats. With rules becoming more intricate annually, manual processes are outpaced. These claims are made in Anthropic's financial services guide to building autonomous AI agents, under the heading "Compliance keeps getting more complex (and expensive)".